# Worked example: a message refused under a content policy in Claude Desktop on 3P

An organization runs Claude Desktop on 3P through an LLM gateway that has a data loss prevention rule against account numbers. A user in the Claude tab sends a message that contains one.

**Turn 1.** The gateway refuses with HTTP `400`. Its own wording goes in `error.message`, and the code `dlp_request_denied` goes in `error.details.error_code`:

```json
{
  "type": "error",
  "error": {
    "type": "invalid_request_error",
    "message": "Account numbers can't be sent to Claude. Questions? Write to data-protection@example.com.",
    "details": { "error_code": "dlp_request_denied" }
  }
}
```

The user sees a card titled **Blocked by your organization’s policy**, which displays that message as plain text. The Code tab shows the same card. This message is far below 1,000 characters, the length to stay under because the card cuts off anything longer. The gateway receives no repeat of the request, since the code stops the session from sending it again.

**Turn 2.** The user types an unrelated question. The new request still contains the message from turn 1, because refusal did not remove it from the conversation. A gateway that read only the latest message would forward the account number here. This gateway examines the full conversation on every request and refuses again.

**Turn 3.** The user edits the original message in the Claude tab, and later requests stop carrying the refused text. Selecting **Rewind** does this in Code, and starting a new task or session also works.

Had the user reached a budget instead, `dlp_request_denied` would have been the wrong answer. That case calls for the response for a spend limit.